"Your own server certificate" is the first of three certificate options for a Claude Enterprise MCP tunnel, and the rule is to choose the first option that fits. It supplies the certificate that the stack's proxy, `mcp-proxy`, needs from a certificate authority (CA) that the tunnel trusts. Use it when the CA key must stay out of the deployment. In exchange, you create a dedicated CA, and you issue and renew the certificate yourself.